# Post-incident review: two key failures in one Kubernetes restore

*An illustrative review for self-hosted Claude Managed Agents.*

**Background.** The team rotated its encryption key after taking a database backup. It later restored that backup and started the old server.

**First failure.** The log said `sealed under a different encryption key`. The on-call engineer edited the `cma-server-keys` Secret and put the newest key in `CMA_STORE__CREDENTIALS_ENCRYPTION_KEY`, which was right. For `CMA_STORE__CREDENTIALS_ENCRYPTION_KEYS_RETIRING`, the engineer first reached for the new release's value. That rule belongs to a redeploy of an older release, and it applies only when the new release has such a value. A restore needs the key that the server held when the backup was taken. The engineer set that key and started the server again.

**Second failure.** The servers became ready, yet `helm upgrade` failed. Once servers start, a Job compares each environment's key with the database, and one key was newer than the backup. The engineer reran the server's `helm upgrade` and read the Job's log from a second terminal while Helm waited:

```bash
server=$(kubectl -n cma-server get deployment -l anthropic.com/role=server -o jsonpath='{.items[*].metadata.name}')
kubectl -n cma-server logs job/$server-environment-<environment-name>
```

The environment name came from `environments` in the server values file.

**Resolution.** The log had the form `Secret {namespace}/{name} records key {key}`, so the engineer ran `kubectl -n <namespace> delete secret <name>` and then the server's `helm upgrade` once more. That run recreated the Secret with a new environment key.

**Follow-ups.**

- Record the encryption key in use alongside every backup.
- State in the runbook that any other error in the environment Job's log means the Secret stays and that error gets fixed.